Each `makeConfirm()` call (Python: `make_confirm()`) hands back a new `confirm` approval callable whose record of approvals is empty. It is an example factory that you write yourself for the beta browser toolset in Anthropic's TypeScript and Python SDKs. Invoke it once per toolset, and build a separate toolset for every user. In this outline, the set is created on each factory call, and `decide()` stands for your own approval logic.

```typescript
import type { BetaConfirmContext } from "@anthropic-ai/sdk/helpers/beta/toolsets";

const makeConfirm = () => {
  const granted = new Set<string>(); // empty on every call
  return async (ctx: BetaConfirmContext): Promise<boolean> => decide(ctx, granted);
};
```